A real estate site generates listing blurbs in PHP. The request never mentioned reasoning, and on Claude Opus 4.8 the replies held no reasoning. After the switch to Claude Opus 5, the code that read the first item of each reply as text started throwing errors.

The default changed between these models. On Claude Opus 5, extended thinking is on by default: leaving out the `thinking:` argument in the Anthropic PHP SDK runs adaptive thinking, where Claude decides when and how much to think, exactly as `['type' => 'adaptive']` would. On Opus 4.8 and Opus 4.7, leaving it out meant no thinking.

Thinking blocks precede the text block in `$message->content`, so the blurb code has to check each block's type:

```php
foreach ($message->content as $block) {
    if ($block->type === 'text') {
        echo $block->text;
    }
}
```